**The three server-side primitives of the Model Context Protocol**

The Model Context Protocol (MCP) defines three server-side primitives: tools, resources and prompts. They differ in who controls them. Tools are model-controlled, which means Claude decides when to call them. Resources are application-controlled, so the host decides what to pull into context. Prompts are user-controlled and are surfaced as slash commands or menu items. This breakdown opens the `resources-and-prompts.md` reference of the `build-mcp-server` skill, part of the `mcp-server-dev` plugin in the anthropics/claude-plugins-official repository.